**Field-level rejection of a planted thinking configuration**

Field-level rejection is what happened to a legacy thinking configuration planted in a measured Claude migration. The configuration used a dated budget-tokens shape. Probes confirmed that every current model refused it outright at the level of the request field. No model comparison could start until the thinking configuration had been re-authored, which is one reason request parameters are checked against the current API surface early in a cost search.